**Why can't a Team plan Admin see Claude usage analytics?**

*At my last job I was an Admin on Claude Enterprise and could look at usage numbers. Now I'm an Admin on a Team plan and can't find them. Isn't Admin the same everywhere?*

For usage analytics, the Admin role differs between the two plans. On Claude Enterprise plans, Admins, Owners and the Primary Owner can all view usage analytics, which matches your earlier experience. On Claude Team plans, only Owners and the Primary Owner can, so Admins are left out. People with the User role can't view usage analytics on either plan. To see the numbers on your Team plan, ask an Owner or the Primary Owner for them, or ask to be made an Owner.